**`/v1/organizations/spend_limits/{id}`**

The `/v1/organizations/spend_limits/{id}` path in the Claude apps gateway admin API addresses a single spend cap, where `{id}` is the cap's `spl_`-prefixed ID. `GET` fetches that cap. `DELETE` removes it and returns `{type: "spend_limit_deleted", id}`. In this example, `$SPEND_LIMIT_ID` holds the `spl_` ID:

```bash
curl -sS -X DELETE \
  "https://claude-gateway.internal.example.com/v1/organizations/spend_limits/$SPEND_LIMIT_ID" \
  -H "x-api-key: $GATEWAY_ADMIN_WRITE_KEY"
```